**"Old patterns": the home for deprecated methods**

"Old patterns" is the heading under which an Agent Skill on Claude Platform files approaches that have been deprecated. A `<details>` block holds the entry, and its `<summary>` labels it:

```markdown
## Old patterns

<details>
<summary>Legacy v1 API (deprecated 2025-08)</summary>

The v1 API used: `api.example.com/v1/messages`

This endpoint is no longer supported.
</details>
```

With this arrangement the history remains available to Claude, and the Skill's main instructions stay free of clutter.